**I figured adding sound files to the Zoom Phone Audio Library and adding a text-to-speech item would be covered by the same write scope. Are they?**

No, the two endpoints are mapped to different write scopes. According to the granular OAuth scopes reference in the Zoom plugin of `anthropics/knowledge-work-plugins`, "Add audio items" uses `phone:write:batch_audios`, whereas "Add an audio item for text-to-speech conversion" uses `phone:write:audio`.

Each has `:admin` and `:master` forms too:

```
phone:write:batch_audios
phone:write:batch_audios:admin
phone:write:batch_audios:master

phone:write:audio
phone:write:audio:admin
phone:write:audio:master
```

The first group belongs to adding audio items, and the second to the text-to-speech endpoint.